Helen, a tenant administrator for a state government deployment, is asked to give the treasury team more places. She opens the portal and finds nothing to type into for that billing account. Where other accounts have boxes for numbers, this one shows a label and the name of an organization.

The label on the **Seats** page in the Claude for government tenant admin portal reads **Managed by**, followed by an organization's name. When it appears in place of the number fields, that organization's **Primary Owners** manage the billing account's seats, a seat being what entitles one person to use Claude. Nothing is broken on Helen's screen. She should note the organization named after **Managed by** and send the treasury team's request to its Primary Owners.